An agency that builds chatbots keeps a separate Workspace for each client, and its billing developer pulls Claude API costs broken down by Workspace and by type of charge. After a busy day the request starts failing with HTTP 400.

Her request goes to the legacy Get Cost Report endpoint, `GET /v1/organizations/cost_report`. The value of `error.details.error_code` in the response body is `too_many_report_groups`, which means that a day in the report has usage in more groups than the report can return. The error message names the endpoint to use instead, so she should read the message in full and have her job log it along with the code.

She should check the code before changing anything, because this endpoint has another HTTP 400 error, `report_page_too_large`, whose remedy is a lower `limit` with paging. For new integrations, Anthropic points to `GET /v1/organizations/analytics/cost`.